**Where does Agemo want to take CodeWords, and why does Lovable come up?**

Co-founder Aymeric Zhuo set out the goal in Anthropic's case study of CodeWords, Agemo's Claude-powered workflow automation platform: "We want to be known for making automation accessible to everyone." He said everyone should be able to build an automation, "whether from WhatsApp, for personal productivity, time management, or things related to work." Lovable served as his comparison. Zhuo said that Lovable managed to make website creation accessible, so that "everyone can build a website now," and that Agemo wants to do the same for automation.